Every Friday, Marcus, an operations lead at a furniture wholesaler, copies messages out of chat and email by hand so that Claude can write up the week's decisions. The copying takes longer than the write-up.

In Claude Cowork, the setup step that replaces this routine is adding connectors, which let Claude work directly with the tools where the conversations live. For the thread-to-decision workflow, which turns a long thread into a decision log entry, Marcus adds one connector for each tool that he wants Claude to use. If decisions happen in both chat and email, each of those tools gets its own connector. Claude is more powerful when it works directly with a person's systems, and the user controls permissions and access, so Marcus decides what Claude can reach.